# How to Start Using the Slack Plugin with Claude Cowork

The Slack plugin from the claude.com plugin marketplace gives Claude Cowork a direct connection to a Slack workspace, and that connection goes through the official Slack MCP server. Using the plugin takes two steps.

**Step 1: Connect your Slack workspace.** The workspace connection comes first, before you work with any channels or conversations. The plugin's marketplace listing states that authentication, permissions and Slack formatting are handled automatically by the plugin.

**Step 2: Interact naturally with your channels and conversations.** Once the workspace is connected, you write requests in ordinary language. The listing suggests trying prompts like these five:

1. "Summarize the latest activity in #product"
2. "Find discussions about Q3 planning"
3. "Draft an announcement about the new release"
4. "Generate my standup update from yesterday's activity"
5. "Create a digest of #eng and #sales this week"

These examples set their scope in different ways. The first names a single channel, #product, and asks for its latest activity. The second and third name a subject, Q3 planning in one case and a new release in the other, with no channel given. The fourth limits the request to yesterday's activity, and the fifth names two channels together with a period of time, this week.